**Q: We rushed through onboarding for Claude for Manufacturing and left several small settings blank. What does it fall back to?**

The plugin's degradation map, its table of behavior for missing configuration, sets these fallbacks:

- **RFQ stale after:** `customer-inquiry-intake` and `rfq-to-quote` use 5 business days, labelled "default, not plant-set".
- **Report depth:** `ncr-writeup` and `root-cause-capa` use full detail.
- **Templates:** skills use a neutral structure and flag that it is not the plant's controlled format.
- **Vocabulary:** skills use canonical names and say they are canonical, not the plant's.
- **Sites:** the plant is treated as single-site, and skills ask before applying any site-scoped value.